An operator who tries the Claude apps gateway on a development machine needs a Postgres database before the gateway will start. A disposable container on port 5432 of the loopback address is enough for local development:

```
docker run --rm -p 127.0.0.1:5432:5432 -e POSTGRES_HOST_AUTH_METHOD=trust postgres
```

Without any database configured, the gateway stops during boot and prints a config validation error. The key named in that error, and the one to fill in within the gateway's `gateway.yaml` configuration file, is `store.postgres_url`.